On the first night of a new monitoring job, the on-call phone at a veterinary-clinic software vendor rings: every request for the signed record of Anthropic's access events came back "not found". The engineer suspects a wrong URL.

The response is expected. The record is the transparency log (beta), part of Access Transparency on Claude Platform, which is offered to eligible customers and read through the Compliance API. Enabling Access Transparency does not create the log. Anthropic creates it when the first Access Transparency event is recorded for the organization after enablement, and until then every transparency log endpoint returns `404`.

The engineer changes the job so that a `404` before the log has ever been seen means "no log yet, try on the next run". After the log exists, each `anthropic_access` or `cmek_preserve` event recorded for the organization is appended to it.